Cache diagnostics on the Claude Messages API sometimes reports a changed request on a turn that still read many tokens from the prompt cache. The response then carries a `*_changed` type in `cache_miss_reason` (one of `model_changed`, `system_changed`, `tools_changed` or `messages_changed`) along with a high `usage.cache_read_input_tokens`. The explanation is that the change came late in the prompt, while an earlier `cache_control` breakpoint still hit. The combination is rare, and although the change is worth fixing, its impact is low.